**Beginner question: Claude called `zoom` and later `cursor_position`. Both sound visual, so do I encode a PNG for each?**

Just for `zoom`. In Claude's computer use toolset (`computer_toolset_20260801`, Messages API), two member tools need an image in their `tool_result`: `screenshot` and `zoom`. The image is a block inside `content`:

```json
{
  "type": "tool_result",
  "tool_use_id": "toolu_01Xf5W1sD8Q9aBcJ7kLmN2pQ",
  "toolset_name": "computer",
  "content": [
    {"type": "image", "source": {"type": "base64", "media_type": "image/png", "data": "iVBORw0KGgo..."}}
  ]
}
```

`cursor_position` is answered with the coordinates written as text. For the remaining members, such as `left_click` and `type`, a brief text acknowledgment like `OK` is enough. Whichever kind you send, keep `"toolset_name": "computer"` on the result, since results without it are rejected.